# Code review: a GKE script that stops a self-hosted Claude Managed Agents sandbox

A teammate proposed a runbook script for stopping a session's sandbox on GKE, to run once the session's agent is paused. The draft deleted the `sandbox` object and added `--force` for speed. The review asked for four changes.

**Delete the pod and keep the `sandbox` object.** On GKE the `/workspace` volume goes with the `sandbox` object, so only the pod should be removed. The revised script looks up the sandbox by session label, reads the annotation that gives the pod's name where it differs from the sandbox's, and uses the sandbox's name otherwise:

```bash
SANDBOX=$(kubectl -n cma get sandboxes \
  -l anthropic.com/session-id=sesn_local_011CZkZAtmR3yMPDzynEDxu7 \
  -o jsonpath='{.items[*].metadata.name}')
POD=$(kubectl -n cma get sandbox "${SANDBOX:?}" \
  -o jsonpath='{.metadata.annotations.agents\.x-k8s\.io/pod-name}')
kubectl -n cma delete pod "${POD:-${SANDBOX:?}}" --grace-period=1
```

**Remove `--force`.** The flag makes the pod disappear from view while leaving it running.

**Do not treat `deleted` as success.** `kubectl` prints that word ahead of the actual stop, and the old pod can run until the command returns. Operators should also be told that a replacement pod can start.

**Document the hang.** Should the command stall after `deleted` appears, Ctrl+C is the right response, and the delete still stands. The operator then treats the pod as a `Terminating` pod and starts by ending its processes with `kubectl -n cma exec <pod> -c worker -- /bin/sh -c 'kill -KILL -1'`, where the pod name is `${POD:-$SANDBOX}`.

The reviewer also requested a warning at the top of the runbook. For an ended session, stopping the sandbox can delete the files, so the operator decides on copying them first, aware that the code runs during the copy. Memory edits not yet uploaded by the worker will be lost.